The setup binary of Claude Platform MCP tunnels (research preview, Docker Compose with programmatic access) refuses to rotate the tunnel token when the `--token-version` value hasn't changed. If you meet that refusal, open `docker-compose.yaml`, find the argument in the `setup` service's command, and raise its integer, for example from `--token-version=1` to `--token-version=2`. Make the edit in the file rather than passing the flag on the command line, because the file is what keeps the new number for future runs of the setup component.